If fallback models on the Claude API run with their defaults and not with your request's `thinking`, `speed`, effort or task budget, check how your client library serializes unset fields. The SDK omits them, but a library that writes them like this resets them on each entry:

```json
{"model": "<permitted fallback model>", "thinking": null, "speed": null}
```

`max_tokens` is the exception and is treated as not set. The cause is the rule for `null` on `fallbacks` entries in the server-side fallback beta `server-side-fallback-2026-07-01`.